mcp-server-fhir ships inside the `healthcare` plugin from the anthropics/healthcare repository, and the plugin's `.mcp.json` wires it in through `${CLAUDE_PLUGIN_ROOT}`. Installing the plugin is therefore the install step for this experimental FHIR server:

```
/plugin marketplace add anthropics/healthcare
/plugin install healthcare@healthcare
```

No build step exists. Node runs `src/index.mjs` directly from its source files, and the runtime has zero dependencies, using only node builtins.